Yusuf, a data engineer at a media company, reaches Claude through Claude Models on Google Cloud (Anthropic managed). He already signs in with `gcloud`, and he wants to inspect one job in a self-hosted environment without hunting for a separate Anthropic key.

He doesn't need one. On this platform the beta Get Work Item endpoint, which retrieves a single work item (a unit of work in a self-hosted environment), uses the platform's own credentials:

```bash
curl https://claude.googleapis.com/v1/projects/$ANTHROPIC_GOOGLE_CLOUD_PROJECT/locations/global/workspaces/$ANTHROPIC_GOOGLE_CLOUD_WORKSPACE_ID/invoke/v1/environments/$ENVIRONMENT_ID/work/$WORK_ID \
    -H 'anthropic-version: 2026-10-21' \
    -H 'anthropic-beta: managed-agents-2026-04-01' \
    -H "Authorization: Bearer $(gcloud auth application-default print-access-token)"
```

The project and workspace ID go into the URL, with the location `global`, and the usual `/v1/environments/.../work/...` path follows `invoke`. The bearer token is printed by `gcloud auth application-default print-access-token`.